Blocked WSL, or a Code shell that is offline on macOS and Linux, can follow from pushing a small MDM profile to Claude Desktop on 3P. A first profile blocks WSL, a behavior covered under `disableWslSessions`, and a profile placed over a Setup configuration cuts off Code's shell until `allowedEgressHosts` is set in Setup. These side effects apply to a profile containing just `organizationAnnouncement` (since 5.1231.0), or that key plus app-behavior keys only. Such a profile preserves other settings and its message beats the console's, but every device should be updated first.